A product designer at a yoga studio's streaming service is sketching the instructor's screen. She asks which recording buttons should appear at each moment, and who should see them.

One answer comes from the example `RecordingControls` React component in the Zoom plugin of anthropics/knowledge-work-plugins, built on the Zoom Video SDK for Web. Buttons render only when `isHost && canRecord`: the user is the host, and `canRecord`, set from `recordingClient.canStartRecording()`, is true. When the session is neither recording nor paused, the only button is "Start Recording". While recording, "Pause" and "Stop" appear. While paused, "Resume" and "Stop" appear.

The buttons call `startCloudRecording()`, `pauseCloudRecording()`, `resumeCloudRecording()` and `stopCloudRecording()` on the recording client. Each call is awaited inside try/catch:

```typescript
const pauseRecording = async () => {
  try {
    await recordingClient.pauseCloudRecording();
  } catch (error) {
    console.error('Pause recording failed:', error);
  }
};
```